# Briefing: controlling which tools the model sees in the Claude Messages API

**Scope.** The Claude Messages API type `MessageCountTokensTool` unites 22 tool types. Six stand alone: the custom `Tool`, `ToolBash20250124`, `MemoryTool20250818`, `WaitTool20261101`, `BrowserToolset20260801` and `ComputerToolset20260801`. Two are for tool search: `ToolSearchToolBM25_20251119` and `ToolSearchToolRegex20251119`. The other fourteen are versions of four tools: code execution (20250522, 20250825, 20260120, 20260521), web fetch (20250910, 20260209, 20260309, 20260318), text editor (20250124, 20250429, 20250728) and web search (20250305, 20260209, 20260318).

Two mechanisms narrow what the model is given.

**Deferring a tool.** A tool whose optional `defer_loading` boolean is true stays out of the initial system prompt. It loads only if tool search returns it through a `tool_reference`.

**Disabling toolset members.** A toolset is one `tools[]` entry, without a `name`, that declares a whole tool family. The browser toolset declares the browser family and the computer toolset declares the computer family. Members disabled in `configs` are stripped from the schema of the tool that the model is served.

**Computer toolset details.** `ComputerToolset20260801` enables every member by default, and zoom is no exception. Only three fields belong in the entry: `type`, `configs` and `cache_control`. The options `display_number` and `enable_zoom` belong to the single-tool form and are not toolset fields. To turn zoom off, use `configs.zoom.enabled`, as in this fragment of an entry:

```json
{"configs": {"zoom": {"enabled": false}}}
```

With that setting, the zoom member is removed from the schema and the other members remain enabled.